`CLAUDE_CODE_BYOC_ENABLE_DATADOG=1` turns on Anthropic operational metrics in a Claude Code self-hosted environment, where cloud sessions run on runners inside your network. The metrics go to `http-intake.logs.us5.datadoghq.com` on port 443, and that host is needed only when the variable is set. In self-hosted environments, which are in public beta on Team and Enterprise plans, this is off by default.